**Your administrator updated a policy, but Claude Code behaves as before**

An organization's update to managed settings doesn't necessarily show up in an open Claude Code session at once, since each managed source is delivered to running sessions on a schedule. Restarting the session is the first step. Should the old behavior continue, the administrator may have changed a source that another, higher-priority managed source outranks. To confirm this, run `/status` in the restarted session: if it reports a source other than the edited one, that reported source is what applies.